**Q: Managed Agents on Bedrock, session with S3 resources. Where do mount failures show up?**

Look for `session.error` events. In the beta Managed Agents API on Amazon Bedrock, a session with an `s3_mount` or `s3_object` resource uses `session.error` events to report a failed mount or copy, or a `working_directory` that cannot be created. These events can report other causes too, so a `session.error` does not always mean one of those problems.

In such a session, the Send Events request (`POST /anthropic/v1/sessions/{session_id}/events`) does not wait for the sandbox and still succeeds if the sandbox does not start. To see the session's events, use List Events or Stream Events (`GET /anthropic/v1/sessions/{session_id}/events/stream`).